**The IDE is running but auto-connect can't find it**

Your IDE is open, yet Claude Code's auto-connect doesn't find it. While connecting, Claude Code validates IDE lockfile entries, and this is the situation in which to skip that check. The environment variable that does so is `CLAUDE_CODE_IDE_SKIP_VALID_CHECK`, and it takes the value `1`. In Windows PowerShell:

```powershell
$env:CLAUDE_CODE_IDE_SKIP_VALID_CHECK = "1"
claude
```